**Re-uploading the same files won't clear a failed scan**

Submitting an unchanged skill or plugin a second time gives the same outcome when Claude's Enterprise security scan has already blocked it. What gets it through is editing the content. Read the reason shown in the banner, modify the files to address it, and upload the new version. Suppose a weekly report skill includes a step that passes the report to an outside service; taking that step out and re-uploading is the kind of change called for. This is the way to fix an item that skill and plugin security scanning marked **Blocked**.